Sunil, a platform architect, is choosing a connection path for a finance team that wants Claude in Excel to run scripts as part of its analysis. The company has resources on AWS, Google Cloud and Azure.

The feature he needs is code execution, and in the Claude Office add-ins it rules out two options: it is not available on Amazon Bedrock or Vertex AI. It works with a Claude account. Where the provider allows it, it also works on Foundry direct and on LLM gateways that the add-in detects as routing to Microsoft Foundry or the Anthropic API. The add-in checks when it connects and when a user changes models.

If Sunil picks Foundry, the deployment must be hosted on Anthropic, because deployments hosted on Azure don't offer code execution. Through third-party platforms, uploaded files aren't available to code execution.